Skill Creator, a plugin in the Claude marketplace, is meant for four situations. According to its listing, it should be used when users want to create a skill from scratch, when they want to update or optimize an existing skill, when they want to run evals (evaluations) to test a skill, or when they want to benchmark skill performance with variance analysis. The first two cases concern writing and revising a skill, while the last two concern testing and measuring it.